**Installation settings in the Claude Plugins API**

In a Claude Enterprise organization, a Plugin that the organization owns can carry installation settings. An administrator writes one through the Set Plugin Installation Setting endpoint of the Plugins API:

```
POST /v1/organizations/plugins/{plugin_id}/installation_settings/{target}
```

The call either sets a value for the first time or changes an existing one, and it applies to one audience per request: the whole organization, or a single RBAC Group.

Two path parameters say what is being written. The first, `plugin_id`, is the ID of the Plugin and begins with `plugin_`. The second, `target`, names the audience. It takes the literal word `organization` when the Plugin's organization-wide setting is meant, or an RBAC Group's ID, which begins with `rbac_group_`, when that group's own setting is meant.

The request body carries `installation_preference`, the setting that the target is to hold for this Plugin. Four values exist: `required`, `auto_install`, `available` and `not_available`.

A successful call returns a `BetaPluginInstallationSetting` object, which describes the setting that the Plugin holds for that one target. The object has no ID of its own. The pair of Plugin ID and target is its address, and those are the same two values that appear in the path.

Access depends on the kind of organization. The Plugins API serves Claude Enterprise organizations only. Claude Platform (Claude Console) organizations cannot use it, and neither can organizations that have HIPAA readiness enabled.